A company name with no context isn't useful, according to the IB/M&A reference of S&P Global's tear-sheet skill, so each related company is listed with its relationship type and a descriptor in parentheses. One example given is "JPMorgan — customer (enterprise analytics platform)". Entries come from S&P Capital IQ data and fall under four headings: the top 3-5 named Customers, Suppliers, Partners (alliances, distribution and joint ventures) and Competitors. Together they form Key Business Relationships, which the reference in anthropics/financial-services claims is absent from most competing tear sheets.